**Stopping a new tool from taking over a neighbour's work**

When a main agent gains a tool from a folded subagent and starts using it on questions that a neighbouring subagent should receive, there are two ways forward. The tool's description can be edited to state what lies outside its coverage, or the neighbouring subagent can be made the next one to fold or merge. Whichever is chosen gets a variant of its own, so it is scored on the eval separately from the original fold. Both remedies are given in the fold step of the single-agent-loop-kit, published by Anthropic on GitHub.